**I've cloned claude-cookbooks and I'm looking at the content moderation folder. Which file does what?**

In the "Content policy enforcement with Claude" cookbook, `engine.py` and `pipeline.py` hold the rule engine and the two Claude stages, the compiler and the extractor. The script `evaluation/run_eval.py` runs the whole pipeline against the labeled samples in all three domains: ad creatives, product listings, and comments and reviews. The notebook `guide.ipynb` is the cookbook itself. It imports the two Python files and covers the schema, rule language, engine, compiler, LLM assertions, extraction, adding rules from plain English, domain swap and evaluation.